An analyst at a health insurer reports that a tool from the company's own plugin vanished from Cowork, and that she can no longer hook up a locally running server to chat. Her administrator, Ken, had just rolled out desktop settings ahead of the Claude Enterprise HIPAA configuration.

Both symptoms are the expected result of setting `isLocalDevMcpEnabled` to `false` in the Claude Desktop policy, which a device management tool installs on macOS and Windows computers. With that value, members can't add local MCP servers to chat or Cowork. Local MCP servers that plugins provide stop loading too, including those in plugins the organization distributes itself. Claude Desktop also skips the setup that connects it to the Claude in Chrome extension. The key is part of Anthropic's sample policy for Cowork (local mode), and Ken's organization decides whether it suits its environment.